A retailer's privacy counsel reads a vendor's promises to keep data safe with suitable measures and to report incidents promptly. Nothing is attached, and no hours or days are stated. She asks whether the wording commits the vendor to anything.

According to the dpa-review skill in the privacy-legal plugin of Anthropic's claude-for-legal repository, both clauses fall short. For security measures, a Data Processing Agreement should have an annex that references specific controls or standards. The phrase "appropriate technical and organizational measures" with no annex is, in the skill's words, an empty promise.

For breach notification, the agreement should define two things: the trigger that starts the clock ("discovery" vs "confirmation") and the timeline. The skill lists timeline tightness and the clock trigger as common fights and calls "without undue delay" vague. The team's actual positions come from the Security standards and Breach notification fields of its playbook.